**Image limits under `computer_toolset_20260801`**

Image limits are enforced by rejection in Claude's `computer_toolset_20260801` computer use toolset: a screenshot or zoom image larger than the model allows fails validation and is not downscaled for you. Every model that supports the toolset accepts up to 2,576 pixels on the long edge and 4,784 visual tokens in total. The application therefore resizes each oversized image before returning it. It must also keep converting Claude's coordinates, which refer to the full-display screenshot it received, back to the real screen.